**Claude Code native binary: zstd compression**

Claude Code, Anthropic's command-line (CLI) tool, has a native binary that is now compressed with zstd, a compression format. Anthropic's changelog announced the change in an entry titled "Claude Code's native downloads are smaller, and it uses less memory." According to that entry, compression cuts the size of two kinds of download, the native install and the auto-update. On Linux x64, each drops from about 340 MB to about 75 MB.